An operations manager for a company's office in Japan is asked to find a Japanese firm that can help the local team adopt Claude. The office already uses AWS, and it also has a mobile app in development.

Classmethod fits several of those points. The Claude Service partners page describes it as a Japanese cloud integrator with expertise in AWS, big data, mobile and AI, delivering consulting, design and development. Its entry carries two labels. One is Preferred, its tier among the directory's three tiers of Global Premier, Preferred and Select. The other is Reseller.

AWS and mobile both appear among its four listed areas of expertise, and its three services run from advice through design to building. The manager can find Classmethod under "Preferred partners" at claude.com/marketplace/service-partners and open its link from there.